**Q: How can I tell when my agent's toolbox should be divided among several agents?**

Anthropic calls this tool set specialization, and its January 23, 2026 article "Building multi-agent systems: When and how to use them" lists three signals that it would help.

1. **Quantity.** An agent with too many tools, often 20+, struggles to select the appropriate one.
2. **Domain confusion.** The tools span unrelated domains, such as database operations, API calls and file system operations, and the agent mixes up which domain applies to a task.
3. **Degraded performance.** Adding new tools makes existing tasks go worse, which suggests the agent has reached its capacity for tool management.

The remedy is to give each specialized agent a focused toolset that matches its responsibilities.